**Keeping thinking blocks valid after an effort change**

On Claude models with preserved thinking, thinking blocks become invalid if an effort-changing `system` message ahead of them was slipped into earlier history, relocated, or deleted. The treatment of those invalidated blocks is covered by `prefix_mismatch_behavior`. Avoiding the problem takes two habits: append the message behind all content sent so far, and resend it in the same spot on every later request. This is the placement rule for per-message effort, the Claude API beta for changing effort mid-conversation.